Solve Intelligence, a builder of AI for patent work, selected its model by testing candidates on real patent work with known answers instead of relying on reputation. More than a third of its team are registered patent attorneys and professionals, so the grading came from people who had done the work. Anthropic's case study, which covers the company's use of Claude, adds that every new model still faces the same tests.